The Claude Cookbook's agentic search harness, a Python loop on the Messages API that runs `claude-sonnet-5-5`, matches the system-card configuration. Reproducing the score of a different Claude model requires two values from that model's own model card: the effort tier and the compaction trigger, which is the input-token threshold at which server-side compaction (beta `compact-2026-01-12`) summarizes the history. Model card numbers are reported at the model's highest effort tier, and the harness sets `effort` to `"max"`.

```python
OUTPUT_CONFIG = {
    "effort": "max",
    "task_budget": {"type": "tokens", "total": 3_000_000},
}
COMPACTION_TRIGGER = 200_000
```